Running and approving payrolls is one of the stated uses of the server that links Claude with Check, a US payroll infrastructure platform. Approval shows up in two tool names in its Claude marketplace listing, `approve_payroll` and `approve_external_payroll`. Bulk work on payroll items appears as `bulk_update_payroll_items` and `bulk_delete_payroll_items`, while the payment side includes `cancel_payment`.